**Decision Guide: Choices in a morning-note Draft**

The morning-note skill in Anthropic's anthropics/financial-services repository has Claude draft morning meeting notes on the stocks an analyst covers. Several parts of the note depend on circumstances.

**Did a coverage company report earnings?** If so, add a quick reaction. Fill a table whose rows are Revenue, EPS (earnings per share), a key metric and Guidance, and whose columns are Consensus, Actual and Beat/Miss. Write an "Our Take" of 2-3 sentences on whether the result is good or bad for the stock and whether the thesis changes. Finish with an "Action": maintain, upgrade or downgrade the rating, and decide whether to adjust the price target.

**Is there a trade idea?** Include one only if it exists. Label it long or short with the company name, give a 1-2 sentence thesis plus catalyst, and state on a risk line what would make it wrong.

**Did nothing happen?** That is still a valid note. The skill suggests saying "nothing material overnight, maintaining positioning".

**Is the note being written early?** Time-stamp the takes. A note drafted at 6am should say that pre-market may change by the open.

**Was a previous call wrong?** Own it in the next morning note. The skill's reasoning is that credibility matters more than being right every time.

**How will it be sent?** Use Markdown text for email or Slack, and a Word document if formal distribution is needed. Either way the limit is 1 page, since the skill expects that portfolio managers and traders won't read more.

The repository describes these outputs as drafts for review by a qualified professional, not as investment advice.